Where does the organization ID for a Claude Platform Terraform project come from, and how does it reach the configuration? Look it up by running `ant auth status` or by opening Organization settings in the Claude Console. Next, declare a variable for it:

```hcl
variable "organization_id" {
  type = string
}
```

Ahead of `terraform init`, `terraform plan` and `terraform apply` with the beta Anthropic Terraform provider, set the value in your shell through `TF_VAR_organization_id`:

```bash
export TF_VAR_organization_id="00000000-0000-0000-0000-000000000000"
```